**Calls, emails and meetings in HubSpot: properties compared**

The hubspot plugin in `anthropics/claude-tag-plugins`, one of the plugins that connect @claude to SaaS services, lists key properties for each HubSpot engagement type. An engagement is an activity record stored as a CRM object. The table sets three of these types side by side.

| Purpose | `calls` | `emails` | `meetings` |
|---|---|---|---|
| Heading | `hs_call_title` | `hs_email_subject` | `hs_meeting_title` |
| Content | `hs_call_body` | `hs_email_text`, `hs_email_html` | `hs_meeting_body` |
| Length or span | `hs_call_duration` (ms) | none listed | `hs_meeting_start_time`, `hs_meeting_end_time` |
| Direction | `hs_call_direction` | `hs_email_direction` | none listed |
| Status or result | `hs_call_status` | `hs_email_status` | `hs_meeting_outcome` |
| Timestamp | `hs_timestamp` | `hs_timestamp` | `hs_timestamp` |

Calls and meetings express time spent in different ways. A call records one value, `hs_call_duration`, measured in milliseconds, while a meeting records a start time and an end time as separate properties.

Emails are the only type of the three with two content properties, `hs_email_text` and `hs_email_html`. They also use `hs_email_subject` where the other two use a title property.

Both calls and emails carry a direction property and a status property. Among the key properties of meetings, neither appears; `hs_meeting_outcome` is listed instead.

One property is common to all three columns. HubSpot requires `hs_timestamp` whenever an engagement record is created, and it accepts the value in ISO-8601 form or as epoch milliseconds. The rule covers meetings too, even though they have their own start and end properties, and it applies equally to notes and tasks.